Ravi, a freelance web developer, has heard that Anthropic publishes an add-on that lets Claude keep a task list and remember his clients and projects. He has a terminal open and wants the exact commands to set it up.

The add-on is the productivity plugin from Anthropic's knowledge-work-plugins GitHub repository, and installing it takes two commands, in this order:

```
claude plugin marketplace add anthropics/knowledge-work-plugins
claude plugin install productivity@knowledge-work-plugins
```

The first command adds the repository `anthropics/knowledge-work-plugins` as a plugin marketplace. The second installs the plugin named `productivity` from that marketplace, whose name follows the `@` sign. The plugin is primarily designed for Cowork, Anthropic's agentic desktop application, though it also works in Claude Code.